**Chats that vanish every morning on virtual desktops**

Agents at a call center sign in to Windows virtual desktops that reset at sign-out. Each morning their chats in Claude Desktop on third-party (3P) are gone. Bogdan, who runs the desktops, is puzzled, because he set up roaming profiles for exactly this purpose.

Roaming profiles alone aren't enough, because by default they leave out `%LOCALAPPDATA%`. Claude Desktop on 3P keeps its data on the device, so users lose whatever the reset doesn't keep, such as chats, tasks, memory, designs, and slide decks.

Bogdan needs to keep each user's whole Windows profile, including `%LOCALAPPDATA%`, from one sign-in to the next, for example with a profile container. He also checks where the app's data sits before choosing one: FSLogix profile containers aren't enough where a user's data is in a `Packages` folder.